Three places deserve a search before you leave self-hosted Claude Managed Agents 0.15.0 or earlier: your scripts, your code's imports, and your alerts. Anything there that refers to a command or an SDK helper package by name needs an edit. On Docker Compose, also check the paths for Compose files you wrote and files you mount, since the new stack can't locate them at the earlier paths. The name to look for is `cma-onprem`, which later releases replace with `cma-server`.